**Am I right that the reviewer in the Timebase Atlas plugin only reports and won't edit my model?**

That's right. The `reviewer` component of the Timebase Atlas plugin checks a Timebase Atlas domain or library and reports its findings without changing anything. The plugin's Claude marketplace listing gives it three uses. One comes before a change, when it checks whether a plan conflicts with what already exists or duplicates it. Another is a check after a change has been made. Carrying out an approved plan over the Atlas MCP write tools is the job of a different component in the plugin, `builder`.